Smart reports, Anthropic's beta feature for reporting on Claude usage in Enterprise organizations, had several exclusions when announced on September 10, 2026. At that time they weren't available with customer-managed encryption keys, HIPAA configurations, or Access Transparency. They also weren't available for Claude Code in organizations with zero data retention, an exclusion that Anthropic stated for Claude Code specifically.